Two credential headers on a single Claude API request were normal in older Anthropic SDKs. If a C# v12, Go v1 or Java v2 client was given a key and a token together, the key traveled in one header and the token in another. That stops with API version `2026-10-21`. Since both kinds of credential now use the same header, clients from C# v13, Go v2 and Java v3 follow the one-credential rule and hold only one.